The update operation for a Claude Managed Agents (beta) environment is a `POST` to `/v1/environments/{id}`. It changes the template from which containers are started, and the change reaches only new containers. Sessions that already exist keep their original config. For example, adding `api.example.com` to `allowed_hosts` under `limited` networking does not open that host to a session created before the update.